`@JsonClassDescription` and `@JsonPropertyDescription` are Jackson annotations that the Anthropic Java SDK reads when it turns a plain Java class into a tool for Claude. The first goes on the class and describes the tool as a whole. The second goes on each public field and describes that parameter. Both live in `com.fasterxml.jackson.annotation`.

```java
import com.fasterxml.jackson.annotation.JsonClassDescription;
import com.fasterxml.jackson.annotation.JsonPropertyDescription;

@JsonClassDescription("Get the weather in a given location")
static class GetWeather {

    @JsonPropertyDescription("The city and state, e.g. San Francisco, CA")
    public String location;
}
```